**Design note: a rollback plan for the move to adaptive thinking on the Claude API**

*Background.* Our service sends Claude API requests with extended thinking, the deprecated setting for earlier Claude models that fixes a thinking budget through `budget_tokens` with `thinking.type` set to `"enabled"`. We are moving to adaptive thinking, where the type is `"adaptive"` and `output_config.effort` sets depth. This note records what can be undone for each target model.

| Model | Setting to use | Return to a budget |
| --- | --- | --- |
| Claude Haiku 4.5, Claude Opus 4.5 | `budget_tokens`, because adaptive thinking isn't available | Not applicable |
| Claude Opus 4.6, Claude Sonnet 4.6 | Adaptive thinking | Possible |
| Claude 4.7 and later | Adaptive thinking | None, since `"enabled"` gets a 400 error |

*Procedure on Claude Opus 4.6 and Claude Sonnet 4.6.* If our evaluations favor the earlier results, we restore `thinking={"type": "enabled", "budget_tokens": 10000}`, shown here as the Python SDK argument. The service applies that change between turns.

*Cache effect.* The request that follows the rollback will miss the prompt cache, as the cached prompt includes the thinking settings. Operators should read that miss as a consequence of the switch.

*Testing.* Before traffic moves to adaptive thinking, we run a sample of real requests and compare answer quality, latency, and `usage.output_tokens_details.thinking_tokens` with earlier results. This matters most for routes going to Claude 4.7 and later models, where restoring the budget is not an option.